Setting up authentication, integrating an SDK and steering clear of common pitfalls all have reference documentation available to developers who add geospatial features to an application with Claude's help. The material on authentication setup, SDK integration patterns and pitfall avoidance comes included with the Amazon Location Service plugin, which is listed in the Claude plugin marketplace on claude.com.